A backend engineer at an online shop is looking at a report showing that automated review would have missed some of her team's old bugs. She has an idea for an instruction that could close the gap, and she wants evidence that it works.

With `/eval-builder`, in beta in Claude Code since December 14, 2026, she can test the idea. The command runs `/code-review` on a test set of old pull requests that introduced bugs later fixed, and it reports which bugs would have been caught. After that report, the engineer can take two steps:

1. Add a rule to `REVIEW.md` for the bugs that `/code-review` missed.
2. Rerun the eval to see whether the rule helped.

The rerun is how she finds out whether her rule made a difference. Running evals counts toward her usage, so the rerun does too.